To find out how the settings of a Claude Managed Agents agent measure up against Anthropic's published security guide, a developer can run a single command in Claude Code. That comparison between the agent's configuration and the guide is the job of this command:

```
/claude-api managed-agents-secure
```

Anthropic's changelog describes it as a way to check a Managed Agents agent against the security guide with one command.